Long exploration calls for Claude to reason more readily and in more depth than `high` effort provides, and the adaptive thinking level meant for that on Claude Platform is `xhigh`. For the readiest and deepest reasoning available, with length bounded by nothing except the request's `max_tokens` value, the level is `max`. Even at these two settings a response may contain no thinking block.